Rahul, a systems engineer at a manufacturer, finds that company policy stops him from switching off Cloud Run's caller check for Claude Gateway. He asks what else is available, and whether placing a load balancer in front would get around it.

The Claude Gateway Terraform (Cloud Run) example in the anthropics/claude-code repository needs the invoker IAM check opened or disabled because the gateway runs its own OIDC. When the preferred `invoker_iam_disabled = true` is unavailable, the fallback is:

```hcl
allow_unauthenticated = true
```

It grants `allUsers` the `run.invoker` role, which is fine on a normal org. Orgs with Domain Restricted Sharing reject `allUsers`, so there it is set to `false`. A load balancer does not bypass the IAM check, so Rahul's workaround would not help. If org policy blocks both `invoker_iam_disabled = true` and the `allUsers` grant, the example directs users to the GKE track.